**Sorting failures on a thread continue request**

A handler for failed attempts to resume a turn on a Claude API message thread needs two branches. In the first are 429 errors, 5xx errors and `resumption_` codes, which go to the troubleshooting steps for the Resumable Messages beta. In the second are codes prefixed with `thread_`, which go to the thread error table. The second branch can deliver a newer response. It belongs to the same turn as the next response in sequence, and if it paused as well, its resumption token is the one to send from that point on.